When a company that already runs development and production on Claude Platform wants a separate space for a testing environment, the job falls to an organization admin, since no other role can create a workspace. The admin visits `platform.claude.com/settings/workspaces` in the Claude Console and clicks **Create workspace**, landing on `platform.claude.com/settings/workspaces/new`. After typing a name and picking an identifying color, the admin clicks **Create workspace** once more to finish.